Accounts, aging, budgets, contracts, departments, entities, tags, transactions, vendors, and three financial statements give their names to the 12 tools of one Claude marketplace listing. In the order shown, the tools are:

- `get_accounts`
- `get_aging`
- `get_budgets`
- `get_contracts`
- `get_departments`
- `get_entities`
- `get_tags`
- `get_transactions`
- `get_vendors`
- `balance_sheet`
- `cash_flow_statement`
- `income_statement`

This set belongs to Campfire, the integration for searching, analyzing, and retrieving Campfire ERP data in Claude.